**Q: Which fields of a Managed Agents deployment file take paths, and which take IDs?**

In a deployment file synced by the Anthropic CLI's `ant apply` (`ant` 2.18.0 or later), the agent and the environment are referenced by path, relative to the deployment file. `vault_ids` is different: it accepts only `vlt_...` IDs. The relevant frontmatter lines in `deployments/nightly.md` look like this:

```yaml
agent: ../agents/summarizer.md
environment_id: ../environments/cloud.yaml
vault_ids: [vlt_...]
```

Because a path won't work there, apply the vault before the deployment and copy its ID from `claude-lock.json`, where `ant apply` records each resource's ID. Every `resources` key in that file is the path as the plan prints it:

```sh
ant apply vaults/team.yaml
jq -r '.resources["./vaults/team.yaml"].id' claude-lock.json
```